**Q: Someone started a Claude Code session on our self-hosted runner, it asked for permission, and they went home. How do I spot sessions like that?**

Query `claude_code_self_hosted_runner_session_idle_seconds{session_id,client_platform}` from the runner's Prometheus endpoint, `GET /metrics`, which shares a port with `/healthz`. It's a gauge with one series per session, and its value is the number of seconds since that session went idle.

The `session_id` label identifies the session and `client_platform` shows where it originated. That makes the gauge useful for terminating sessions stuck on an unanswered permission prompt, which is your situation. Runners execute Claude Code cloud sessions in self-hosted environments, which are in public beta on Team and Enterprise plans.